**Q: I'm new to this. Our IT team put AWS keys in the managed settings on every laptop, and now Claude Code seems to skip the connection we set up in the Enterprise Admin Console. Are the two related?**

They can be. Claude Code doesn't use the console connection when two things are both true: the base URL on the **Connection** page isn't your cloud provider's own service address, and the computer's managed settings set a cloud credential such as `AWS_ACCESS_KEY_ID` or `GOOGLE_APPLICATION_CREDENTIALS`. Run `/status` in Claude Code, and it names the credential.

A VPC endpoint counts as the provider's own service address, so it doesn't trigger this conflict. Microsoft Foundry is the exception: there, no base URL counts as the provider's own service address.